The maintainer of an open-source invoicing tool is writing a demo script that strangers will run with their own Claude API credentials. On the maintainer's machine it uses a personally uploaded package of invoice-layout rules. Will that reference mean anything to someone else?

It won't carry over. The package is a custom Agent Skill, an uploaded folder of instructions, scripts, and resources, and a custom Skill is private to the workspace it belongs to. Anthropic's pre-built Skills (`pptx`, `xlsx`, `docx`, `pdf`) are the ones available to all users, so a public demo should rely on one of those. A Python `container` argument that readers can run as written:

```python
container={"skills": [{"type": "anthropic", "skill_id": "pdf", "version": "latest"}]}
```

The Messages API request also needs the code execution tool in `tools`. Readers who want the layout rules can upload that folder as a custom Skill in their own workspace.